Twenty seconds of silence on a Claude Sonnet 5.6 stream can be normal when the request uses strict tool use or structured outputs. With those features, output comes in larger pieces, and events can be up to 30 seconds apart. A client that gives up after 10 or 15 idle seconds could abandon such a stream early. The setting to change is the idle timeout, which must be raised if it is short.